A graduate student named Arjun found a public tool server for his research that asks for no account. He added it to claude.ai from the terminal, saw no Connect button on the page, and pressed Enter in the waiting command. Claude Code printed a message containing `works without a sign-in, but claude.ai hasn't marked it as connected`.

Arjun was using `claude mcp add --web`, which adds a remote MCP (Model Context Protocol) server to a claude.ai account as a connector. After this message the command stops, and Claude Code won't load the connector's tools.

To make the tools available, he adds the server to his Claude Code configuration with `claude mcp add --transport http` instead of relying on the claude.ai connector. The `--web` form leaves that configuration unchanged, while `--transport http` puts the server there.